**Switching models mid-conversation with Claude Opus 5.6 thinking blocks**

*Our router sometimes hands a turn to another model. Does reasoning from Opus 5.6 travel along, and should I delete it if it doesn't?*

It doesn't travel, but keep it. Thinking blocks, which hold a model's reasoning from earlier turns, carry over from Claude Opus 5.5 to several other models. Blocks from Claude Opus 5.6 don't carry over, and the API drops them from requests to other models.

Because the API handles the dropping, your code should keep sending the full history with the blocks included. If the router later sends the conversation back to Claude Opus 5.6, that model can then read its own earlier blocks.